Claude Platform OAuth, a beta service, powers features such as Signing in with Claude and Linked billing. Signing in with Claude lets a product's users sign up for the product and log in to it with their Claude account. Linked billing lets a product's customers pay, through their own Claude organization, for the Claude usage that happens in that product.